Mei Ling likes very small container images and strips out everything that a service doesn't use. Before packaging her company's Claude Code sign-in service, she wants the list of shared libraries that have to stay.

For the Claude apps gateway, the list has one entry: a C library. The `claude` binary that runs the gateway has no other dynamic dependencies.

Which C library depends on the build she downloaded. The `linux-x64` and `linux-arm64` builds need glibc in the image. A build with `-musl` appended, such as `linux-x64-musl`, needs musl. If Mei Ling picks a musl-based base image, she downloads the `-musl` build, and if her base has glibc she takes the build without the suffix. Apart from libraries, the image also needs a writable state directory and the `claude gateway` container command.